**`cache_read_input_tokens` as a caching check for Claude Desktop gateways**

`cache_read_input_tokens` is a usage field that shows whether an LLM gateway preserves prompt caching for Claude Desktop on 3P (third-party). Read it in the usage fields that the gateway returns or logs for Claude Desktop traffic. After the first request of a session, the value should be well above zero on most requests. A value of zero on every request means it is time to review the gateway's request transformation and caching settings.